A spreadsheet add-in has an older Claude integration with a hand-tuned table: a small `budget_tokens` value for formula lookups and a large one for forecasting questions. Its developer wants Claude to choose the depth itself and asks where the number goes.

It has no place in adaptive thinking. That mode takes no `budget_tokens`, because Claude decides for each request whether to think and for how long, with no fixed budget. Code that sets a budget has to be migrated from extended thinking. In the Python SDK, the new request carries only the type:

```python
client = anthropic.Anthropic()

response = client.messages.create(
    model="claude-opus-5-6",
    max_tokens=16000,
    thinking={"type": "adaptive"},
    messages=[{"role": "user", "content": "Why does my forecast formula drift each quarter?"}],
)
```

To influence how often and how deeply Claude thinks, the developer sets effort, which is the main control.